**Staring at response headers from the Claude API for the first time. There are a few ID-looking ones. What does each mean?**

Three of them identify the call and who made it.

`request-id` names this one request. It is globally unique and looks like `req_018EeWyXxfu5pfWkrYcMdjWG`. When you contact support about a particular request, this is the value to include.

`anthropic-organization-id` tells you which organization the credential on the request belongs to.

`anthropic-workspace-id` tells you which workspace that credential resolved to, with a value such as `wrkspc_01AbCdEfGhJkLmNpQrStUvWx`.

So the first differs from request to request, while the other two describe the credential you authenticated with. If you call through Claude Platform on AWS, an AWS request ID, `x-amzn-requestid`, appears next to `request-id`.